The Ninout connector gives Claude two kinds of analysis for forms on the Ninout platform. One concerns the forms themselves: Claude can analyze the structure and branching of forms that already exist. The other concerns the results: once responses have come in, Claude can aggregate and analyze them. Response analysis takes place directly in the chat where the user is talking with Claude.